**Q: I figured a crate's features only affect that crate. So adding `anthropic` can't change how serde_json or logging is configured for the rest of my Rust project, right?**

That isn't how Cargo works: it unifies features across a build, so what Anthropic's Rust crate (public beta) turns on in a shared dependency applies to your other dependencies too. Three settings are affected. The crate's default `log` feature enables tracing's `log` feature, so it reaches your other dependencies. The crate also enables serde_json's `preserve_order` and `float_roundtrip`, with the same spread.

There is a difference in control. `log` is a default feature that you can drop with `--no-default-features`, whereas the two serde_json features are always enabled by the `anthropic` crate.